**Q: If I unlink an app from my Claude Console organization, do charges stop instantly? And does the usage history vanish?**

Charges stop soon, but not instantly. After you end a linked billing connection (the beta feature where Anthropic bills your organization for a third-party app's Claude usage), new calls usually stop within about 10 seconds. Calls that were already running finish, and your organization is billed for them.

The history remains: past usage stays in Usage and Billing. If you want the app linked again later, the connection has to be approved again, which takes a user with the Admin or Billing role.